**Q: I'm an artist, not a coder. Everyone says the Claude Blender connector runs on Python, so I assume I'd have to learn scripting first?**

You don't need to know Python to use the Blender connector in Claude Desktop. You describe the result you want in ordinary language, and Claude writes the Python and runs it against your open scene through Blender's Python API. For example, you might ask it to rename objects so the names match their contents, and Claude handles the code. If you'd like to check what is about to happen, or pick up some scripting along the way, ask Claude to show you the code first so you can review it or learn from it.